The owner of a landscaping crew is annoyed. One of his workers forgot to clock out, everyone knows the crew usually finishes at five, and he wonders why the software can't just fill in the time.

The anomaly rules of the payroll-prep skill, part of Anthropic's Small Business plugin, explain the refusal. A missed clock-out has exactly one right answer, and that answer lives with the employee and the owner. A system that enters 5:00 PM because it is the usual time produces a paycheck that looks completely normal and is wrong, and nobody catches it because the report shows a clean 8-hour day.

The rules weigh the costs directly: a flag takes the owner ten seconds, while a guess costs someone their correct pay and costs the owner the crew's trust in the whole system. Claude therefore asks him what the worker actually worked.